The network engineer at a civil engineering firm is reviewing how staff will reach the company's Claude organization. He is used to limiting business tools by network address and tightening how login sessions behave, and he wants to know which comparable controls exist for Claude before he signs off.

The Help Center documents three access-security controls for admins of a Claude organization. IP allowlisting restricts access, and is covered in "Restrict access with IP allowlisting." Tenant restrictions are covered in "Enforce tenant restrictions." Session security settings have their own article, "Configure session security settings." The engineer can open all three from the "Reference" list on the Claude Academy page "Set up and govern Claude" and follow each article for the configuration steps.